**Q: We run some machines on plain systemd and the rest on Kubernetes. I assumed the CrowdSec skill for Claude only handles Docker containers. Is that right?**

No, Docker is one of three kinds of environment it covers. The CrowdSec skill in the Claude marketplace works across bare-metal/systemd, Docker and Kubernetes, so both your systemd machines and your Kubernetes clusters are in scope. In each of these, the skill lets you install, configure, manage and debug the CrowdSec Security Engine directly from your terminal. Its marketplace listing also says that it detects your environment automatically, and one of its example prompts is written for Kubernetes: "Enroll my Kubernetes cluster in the CrowdSec Console".